**Q: I'm new to this and want to check my plan. For the Zoom plugin's "Virtual Agent Campaign Web and Mobile Wrapper" use case, I should get the web side working before touching the mobile apps, correct?**

Correct, the typical flow begins on the web. In this use case from the partner-built Zoom plugin for Claude, step one is to configure campaign targeting and publish the bot flow. Step two is to validate web behavior, using campaign controls and event listeners. Mobile work appears only at step three of six, when the same campaign URL is embedded in Android/iOS WebView containers. By the time the Zoom Virtual Agent campaign reaches the native wrappers, its bot flow is already published and its behavior on the website has been checked.